The September 24, 2026, benchmark runs of Claude Sonnet 5.5, which Anthropic reports in its Claude Platform guide "Optimizing for cost and intelligence," used a pre-release build of the model. No attempt in those runs was answered by a fallback model, meaning a different model responding in place of the one under test. The scores and token counts from that date belong to the pre-release Claude Sonnet 5.5 build.